**A colleague's script charts Claude spend per workspace and batch share. We're on a seat-based Claude Enterprise plan. Will it work for us?**

Those two charts won't. A Claude Enterprise organization can't split Usage and Cost Analytics reports by API key, workspace or service tier. Per-key reads, per-workspace reads and the batch-share read (which relies on the service tier split) don't apply to you. Your plan type adds a second limit: on a seat-based plan, both `GET /v1/organizations/analytics/usage` and `GET /v1/organizations/analytics/cost` reflect usage credits only. Remove the `api_key_id`, `workspace_id` and `service_tier` groupings from the script, and label the remaining totals as usage credits so that nobody reads them as broader figures.